**Branch on the error code, not the status**

A handler written as "on 404, resend everything" misfires on Claude API message threads (beta). A nonexistent model yields the same status as a thread that can't be continued. Nor will the response tell you whether the thread expired or failed for some other reason. The condition to test before sending the full conversation in a new create request is whether `error.details.error_code` equals `thread_not_found`.